`/regulatory-legal:cold-start-interview` is the setup skill of the Regulatory Counsel plugin in Anthropic's claude-for-legal GitHub repository. It instructs Claude to write three sections into the plugin's config file immediately after the first section, following the template:

```
## Who's using this
## Available integrations
## Outputs
```

The `## Outputs` section already exists, so Claude is told to merge into it. The merge makes the work-product header conditional on the user's role.